`ci_lo` and `ci_hi` are the lower and upper bounds of a Wald confidence interval in `PairedDelta`, the case-by-case comparison of a variant with a reference in hillclimb state schema v2 (claude-api skill eval reports). The interval is computed over the per-case deltas. A third field, the boolean `significant`, is true when zero lies outside those bounds.

```ts
ci_lo: number, ci_hi: number,   // Wald CI over per-case deltas
significant: boolean,           // CI excludes zero
```